**Where the data in a Claude Cowork on-call handoff comes from**

An on-call handoff brief draws on pages, support escalations and deploys, and each kind of data reaches Claude Cowork through a different connector. Pages, including the alert that fired, the ack time and the resolution, come from the PagerDuty connector. Incident-channel discussion and what customer support raised in #support-escalations come from the Slack connector. Production deploys shipped during the shift, each with a change summary, come from the GitHub connector, which is optional for this task.